**Reading the Zoom Video SDK token code, it looks like the issued time is backdated a little and the token lasts two hours. Have I got that right?**

You have. The Session Join Pattern guide in the partner-built Zoom plugin, from Anthropic's knowledge-work-plugins repository, sets the JWT's `iat` (issued-at time) to the current Unix time in seconds minus 30. It then sets `exp` (expiry time) to two hours after `iat`. The Python example reads:

```python
iat = int(time.time()) - 30
exp = iat + 60 * 60 * 2  # 2 hours
```

The expression `60 * 60 * 2` is 7,200 seconds. Because `exp` is counted from the backdated `iat`, the token expires 30 seconds short of two hours after it is generated. The guide's Node.js example uses the same offset and the same duration.